Customers of a sneaker retailer can already search and compare shoes through an assistant built on Claude for commerce, the open-source blueprint for shopping and merchant agents. Now they are asking it where their orders are, and the developer wants to add that one capability without regenerating the project.

In Claude Code, with the blueprint's plugin installed, the developer runs:

```
/add-commerce-flow
```

This command extends an existing agent by a single flow and does three things for it. It copies the flow's skill, wires up the tools that skill calls, and writes the flow's first eval cases, so the new capability arrives with tests. For order questions, the shopping agent's customer care skill is the relevant one among its five on-demand skills. A team with no agent yet would use `/scaffold-commerce-agent` instead, since `/add-commerce-flow` needs an agent to add to.